Pinning an agent version and overriding its settings can happen in one session create request in Claude Managed Agents (beta). A developer comparing models against a fixed agent version, for instance, wants that version's prompt and tools with only the model changed. The overrides object (`type: "agent_with_overrides"`) allows this: it names the agent by `id`, names the base by `version`, and layers any of `model`, `system`, `tools`, `mcp_servers` and `skills` over that base. Dropping `version` makes the object follow the latest version of the agent instead.